A backend engineer is writing a setup checklist for new hires and wants to list every extra tool they must install by hand alongside Claude Code. A colleague mentioned that the assistant depends on a separate program to look through files, and she wonders whether that deserves its own step.

The program is ripgrep, a dependency of Claude Code that matters for search. A manual step is normally unnecessary, because ripgrep is usually included with Claude Code. "Usually" is the accurate word, so her checklist should not claim that it is always there. The practical wording is: install Claude Code, start working, and treat a failing search as the signal to act. If search fails on someone's machine, Claude Code's search troubleshooting guide is the place to go next.